When a retry doesn't fix verification of a cloud account that you're linking, the next clues are already on screen. Claude Platform's Verification Portal prints probable causes beneath the “Couldn’t verify access” message, and these come ahead of any cloud-specific checks, such as AWS resource control policies. So the order is **Try again**, then the portal's listed causes, then the cloud checks. To compare what you ran against the setup steps, the button to click is **Back to instructions**.